**Q: So support for MCP Roots, Sampling and Logging ends exactly one year after they're marked deprecated, right?**

That reading is too short. Under SEP-2577 (created 2026-04-14), each Model Context Protocol specification version that includes Roots, Sampling and Logging supports them for one year after that version's own release. Versions released within a year of the deprecating version must still include the features, and each of those starts its own one-year period. A version published late in the window therefore extends support past the first anniversary of the deprecation. One condition applies: this rule relies on the one-year-per-version support policy, which was proposed in a separate SEP and which SEP-2577 assumes.